# Design note: a standard Claude setup for a Team or Enterprise organization

**Goal.** Give every member of the organization the same Claude customizations: a release-note skill (written instructions for the task), an MCP connector to the issue tracker, and a command and an agent for release work.

**Options considered.** Claude allows a skill or a connector to be added individually, with no plugin involved. That suits a single item. This setup has several parts meant to be installed and shared as one unit, which is the case plugins are for; a team's standard setup is a typical example.

**Decision.** Build one plugin. A plugin is an installable package, and it can contain all four component types needed here: skills, MCP connectors, commands that a user runs by name, and agents that Claude hands parts of a task to.

**Rollout.** On Team and Enterprise plans, Owners manage plugins. An Owner can add the organization's own plugins, install some plugins for everyone, and decide which plugins members are able to add.

**Known limit.** Components differ by app. Members working in chat get the plugin's skills, commands, and connectors. The agent runs in Cowork and Claude Code, so release work that relies on it belongs in those two.

**Possible public listing.** Anthropic's directory accepts connector and plugin submissions for review from anyone on a paid Claude plan, and applying to a partner program first isn't required. Because this organization is on Team or Enterprise, an Owner would have to be the one who submits it.